**Q: I've been avoiding the Ask Claude panel in our Claude for Government admin portal because I figured every question draws down our credits. Is that right?**

No. Asking Claude questions in the Ask Claude panel doesn't use your organization's credits. Ask Claude is the panel in the Claude for Government admin portal where administrators ask about the product and about their own deployment, for example what a setting does or who is close to a usage limit. The service does record counts such as tokens used for Ask Claude, but the questions in this panel don't consume the organization's credits.